Before a translator pastes the next episode's script into a subtitle-editing assistant, the app should check how much conversation is really in play. Earlier parts were already condensed, and the developer worries that measuring might itself set off another round of summarizing.

It will not. The token counting endpoint, `/v1/messages/count_tokens`, applies `compaction` blocks that are already in the prompt and never triggers a new compaction, even when the request includes the `compact_20260112` edit. Those blocks hold the summaries written by threshold compaction, a beta feature of the Messages API.

```python
count_response = client.beta.messages.count_tokens(
    betas=["compact-2026-01-12"],
    model="claude-opus-5-6",
    messages=messages,
    context_management={"edits": [{"type": "compact_20260112"}]},
)
print(count_response.input_tokens)
```

In this Python call, `messages` is the stored history with its blocks. The printed number is the effective token count after previous compactions.